**Where the role comes from in a hand-written Go v2 message (Claude API)**

In Go SDK v1, a message written by hand stated its role as a field value:

```go
anthropic.MessageParam{
	Role:    anthropic.MessageParamRoleAssistant,
	Content: blocks,
}
```

Version 2 (API version `2026-10-21`) takes the role from the type you choose. Each role's type writes its own role when marshaled, so you drop the `Role` line, move `Content` into the role's struct, and set the matching union field. The assistant turn above becomes `anthropic.MessageParam{OfAssistant: &anthropic.AssistantMessageParam{Content: blocks}}`.